The memory-enabled follow-up session in the Claude Cookbook context engineering tutorial (March 20, 2026) used the Claude API's memory tool three times. It ran `view` on `/memories`, then `view` on `/memories/aging_model_organisms_comparison.md`, a notes file of roughly 2,700 tokens left by the first session. Next it read only the four review documents that the notes did not yet cover: Drosophila, zebrafish, naked mole-rat and rhesus. Its last memory call updated the existing notes file with `str_replace` instead of creating a new file.